**We assumed we'd have to write our own code to continue after `pause_turn` when using the Claude tool runner in TypeScript. Is that still necessary?**

That depends on your SDK version. From `@anthropic-ai/sdk` 0.121.0, the beta tool runner (`client.beta.messages.toolRunner`) resumes a turn whose `stop_reason` is `pause_turn` by itself. On 0.121.0 or later you can leave the continuation to the runner.

Make sure your own per-turn checks don't get in its way. If you stream with `stream: true` and inspect `stop_reason` after `finalMessage()`, treat `pause_turn` like `tool_use` and let the loop carry on. For a turn that carries a tool call, those two are the values to continue on, and any other value is a reason to stop.